Given a workspace ID, the service accounts in that workspace come from GET /v1/organizations/workspaces/{workspace_id}/service_accounts as `SyncPageCursor[ServiceAccountWorkspaceMember]`. Posting to that path adds another service account to the workspace, and the response is one `ServiceAccountWorkspaceMember`. The Anthropic Python SDK places both requests under `client.organization.workspaces.service_accounts`, as the methods `list` and `add`, each with `workspace_id` as the first argument.

```python
# client is the SDK client; params holds keyword parameters
accounts = client.organization.workspaces.service_accounts
accounts.list(workspace_id)           # GET
accounts.add(workspace_id, **params)  # POST
```